A maintainer of Anthropic's small-business plugin has noticed a quirk in how one accounting tool behaves. He wants to record it and write a sample conversation, but fears that naming any brand breaks the ban on favouring vendors.

The plugin's `shared/connector-neutrality.md` allows both. Vendor-specific technical notes are fine: a file like `shared/quickbooks-report-traps.md` documents real behaviour of one connector, which is "not a preference; it is a gotcha." Such files are kept, labelled as connector-specific, and joined by sibling files for other connectors as their traps are found.

Worked examples may also name a vendor, since "An example has to run on something." Naming QuickBooks in a transcript is acceptable. Saying "let's connect QuickBooks first" as advice is not. Examples show the owner's tool being used, never being chosen for them, so his sample features an owner who already has that tool.